Monokai, Dracula, Tokyo Night, Nord and Everforest are the five IDE/terminal themes offered to Claude as design inspiration in a prompt guide from Anthropic's AWS re:Invent 2025 demo. They serve a broader instruction, which is to produce distinctive interfaces by taking established design languages and mixing them in unexpected ways. The list sits in the `<use_interesting_themes>` block of `prompts/FRONTEND_AESTHETICS_GUIDE.md`, in the archived repository `anthropics/riv2025-long-horizon-coding-agent-demo`.